Backers of a crowdfunding analytics tool get campaign reports from an agent on Claude Opus 5.6. The developer wants reports that wrap up neatly, plus a stop that no single response can run past. So far a wall-clock timer in his code kills slow jobs.

Two Claude API settings cover the two needs. `task_budget` (beta) is the target Claude paces against across the agentic loop, and it is advisory. `max_tokens` is the absolute ceiling that prevents runaway generation in each request. In Python:

```python
with client.beta.messages.stream(
    model="claude-opus-5-6",
    max_tokens=32000,
    output_config={"task_budget": {"type": "tokens", "total": 90000}},
    messages=[{"role": "user", "content": "Analyze this campaign's pledge history."}],
    betas=["task-budgets-2026-03-13"],
) as stream:
    response = stream.get_final_message()
```

A response that reaches the ceiling is truncated and carries `stop_reason: "max_tokens"`, so the value should be reasonable for the work one request does.